A catering company wants an agent that turns event briefs into shopping lists quickly and then notifies the ordering system, so that nothing has to poll for results. It is built with Managed Agents on Claude Models on Google Cloud (Anthropic managed).

Both wishes meet a limit on this platform. The speed comes from fast mode, and within Managed Agents here only Claude Opus 5.5 has it. Claude Fable 5.2 and Claude Mythos 5.2 have fast mode on this platform in Messages API requests, which doesn't help the agent, so Claude Opus 5.5 is the model to pick.

The notification would come from Managed Agents webhooks, which are unconfirmed on this platform: not verified either way. The developer should check whether the webhooks documentation page names the platform. If it doesn't, webhooks need a test before the ordering system depends on them.